A token, a CA pair, or a server certificate pair: a Kubernetes install of a Claude Enterprise MCP tunnel receives one of these as a Secret, depending on who creates the certificates. An Owner's setup token goes under the key `setup-token` in `tunnel-setup`. A certificate authority (CA) that you made goes in as `ca.crt` and `ca.key`, in `tunnel-ca`. A server certificate that you issued goes in as `tls.crt` and `tls.key`, in `tunnel-tls`. Whichever Secret you create belongs in the same namespace as the install, which is `mcp-tunnel` unless you chose a different install name.